Notifications to Fatima's order-handling agent have started arriving late at her `https` callback URL. Her endpoint is healthy, and she cannot tell whether the shop is quiet or the MCP server is holding deliveries back on purpose.

With webhook delivery in the MCP Events extension (SEP-3415, created 2026-10-05), the client registers a callback through `events/subscribe` and refreshes the subscription under a TTL. That refresh is where Fatima should look. A server that rate-limits its outbound webhook deliveries surfaces it through `deliveryStatus.throttled` and `retryAfterMs` on the next refresh, so her client can log or display those fields.

These fields are a visibility hint for the client and not a backpressure mechanism. They report that the server is throttling, and this revision of the extension has no protocol-level flow control.